Administrators who want particular domains blocked across all of Claude's web searches through the plugin have a control at the gateway level. They can place a domain blocklist on the AgentCore Gateway that carries the searches, and it then covers each search made through that gateway. The Claude marketplace plugin offering this administrator setting is AWS Web Search.